# Symptom: the watcher on Google Cloud Storage never finds a Safety Case

**Setting.** Enterprise Frontier Safeguards (beta), with a Case bucket on Google Cloud Storage that was created from the Terraform file in the Claude Console. A scheduled job lists `review-cases/` and reports nothing new on every run.

**Cause.** The job uses Amazon S3 paths. In a Cloud Storage bucket set up with that Terraform file, every path begins with a folder named after your Anthropic organization ID, so the files sit one level deeper than the job looks.

**Fix.** Call the JSON API's `Objects: list` method on a schedule for these two locations, and alert on each new object:

```text
<organization ID>/review-cases/
<organization ID>/review-notices/
```

**A second gap in the same job.** It watched only for Safety Cases, the files that ask your team to investigate a set of messages. Anthropic can also write Safety Notices about those cases. The notices it writes as files land under `review-notices/`, one per file, and both triage staff and reviewers read them. Alerts belong on both locations so that the team can respond promptly.

**If your bucket is on Amazon S3 instead.** The prefixes are `review-cases/` and `review-notices/`, and two methods work without altering the bucket:

- Run `ListObjectsV2` on both prefixes on a schedule and compare each listing with the one from the previous run.
- Enable AWS CloudTrail data events for the prefixes, then match `PutObject` and `CompleteMultipartUpload` in an Amazon EventBridge rule.

Changing the S3 bucket's own notification settings to get alerts is something Anthropic doesn't recommend.